Switching off a rule takes either a one-line change, `enabled: false` in the rule's frontmatter, or deletion of the file that holds the rule. Those files should also be ignored by git, with an entry added to `.gitignore` when one is needed:

```
.claude/hookify.*.local.md
```

Both practices apply to the markdown rule files that the hookify plugin reads.